A university IT technician has copied a path for the Zoom AI Companion API into a script, but it starts with a slash and has no host name, so the request has nowhere to go. What belongs in front of it?

The missing piece is the base URL, the fixed prefix that comes before an endpoint path. According to the `ai-companion.md` reference in the rest-api skill of the Zoom plugin (in Anthropic's knowledge-work-plugins repository), the base URL for the Zoom AI Companion API is `https://api.zoom.us/v2`. The reference lists its endpoint path without that prefix, so the technician joins the two:

```
GET https://api.zoom.us/v2/aic/users/{userId}/conversation_archive
```

The `{userId}` part is a placeholder in the path template. For how to authenticate the request, the reference points to a separate file, `authentication.md`.